**Which keys in my plugin's manifest end up in which API fields? I'm authoring my first plugin.**

The Claude Enterprise Plugins API maps four declared values:

| Declared in the manifest | Plugin object field |
| --- | --- |
| `name` | `name` |
| `displayName` | `display_name` |
| `description` | `description` |
| `version` | `manifest_version` |

Each of the last three reads `null` when no value is declared.

Git adds a second place to look. A plugin synchronized from Git also has an entry in `marketplace.json`, the file listing the marketplace's plugins. That entry sets the plugin's `name`, and it can set `displayName`, `description`, and `version` too. For such plugins, what the API returns can differ from the plugin's own `plugin.json`.